OAuth Client ID Metadata Documents carry two levels of obligation in Model Context Protocol (MCP) authorization, version 2026-07-28. MCP clients and authorization servers SHOULD support them for client registration. Any MCP implementation that does support them MUST follow the requirements of the IETF draft titled "OAuth Client ID Metadata Document", identified as draft-ietf-oauth-client-id-metadata-document-00. The mechanism lets a client use an HTTPS URL as its client identifier.